"An interviewer who makes people re-type what they've already written has failed the first job of an interviewer." That reasoning leads to a concrete instruction for Claude: presume the information already exists in writing and request a link or pasted text first, using "Paste a link or a doc, or give me the short version" whenever the answer would run past one sentence. The instruction appears in the cold-start-interview skill, which sets up Anthropic's law-student plugin in the claude-for-legal repository.